**I pinned a model on our Agent Platform gateway and now Claude Code gives me no effort levels or extended thinking for it. What happened?**

A likely cause is that your Claude Code version doesn't recognize the model ID you pinned. When Claude Code reaches Google Cloud's Agent Platform through an LLM gateway (your organization's proxy) and the pinned ID is unknown to it, features such as effort levels or extended thinking can stay disabled for that model.

The fix is to tell Claude Code what the model supports. For a model pinned with `ANTHROPIC_DEFAULT_OPUS_MODEL`, declare its capabilities in `ANTHROPIC_DEFAULT_OPUS_MODEL_SUPPORTED_CAPABILITIES`. That variable has Sonnet and Haiku counterparts, for models pinned through `ANTHROPIC_DEFAULT_SONNET_MODEL` and `ANTHROPIC_DEFAULT_HAIKU_MODEL`.